Structured outputs on the Claude API consist of two features. The first is JSON outputs, configured through `output_config.format`, which sets the format of Claude's response. The second is strict tool use, turned on by setting `strict: true` on a tool, which guarantees schema validation on tool names and tool inputs. One feature shapes what Claude answers directly, and the other governs the calls Claude makes to tools.